**Q: What did Austin Lau build with Claude Code, and how fast?**

He built two workflows, and he had both one week after deciding to follow a colleague's Claude Code installation guide. Lau, a growth marketer at Anthropic, made a Figma plugin that generates ad creative variations with a single click. He also made a Google Ads copy workflow, which helps him brainstorm and refine ad copy and then exports it to CSV files that are ready for upload. Anthropic's January 2026 article on its Growth Marketing team reports the result this way: work that used to take 30 minutes per ad came to take 30 seconds.